No account is exempt when earlier turns of a conversation get edited on Claude Opus 5.6 or Claude Sonnet 5.6: the Claude API enforces its history-editing check for all of them. Portability is restricted as well. Handing a conversation from either model to an earlier Claude model does not bring the thinking blocks along, and those blocks are usable only by the producing account or one linked to it, never by an unrelated account.